A Specification Enhancement Proposal (SEP) is the mechanism for changing the Model Context Protocol (MCP) itself. Any change to the protocol has to go through one, and every SEP needs a sponsor, which is either a working group or the Core Maintainers. Two kinds of change are exempt: bug fixes and clarifications can be made without a SEP.